Picture an interface with room for only a line or two of status text, fed by an agent whose mid-task messages run to a paragraph. If the agent is Claude Sonnet 5 on the Claude API, the mismatch is corrected in the prompt. Spell out the length and content that the user-facing progress updates should have, and supply example updates. The same two steps apply when Claude Sonnet 5 reports details other than the ones the use case calls for.